# How Claude Tag Answers Questions in Slack

Claude Tag is used from Slack. One of its jobs is finding answers: it searches the documents connected to a channel and replies in the thread. Typical uses are looking up a policy, checking a runbook, recovering a decision made earlier, and answering from the Slack channel alone.

## The shape of a request

An answer-finding prompt is a Slack message addressed to `@Claude`, posted in the channel where the question came up. Claude Tag then searches either the connected docs or the channel's history. While it works, it posts progress in that message's thread, and the finished answer arrives in the same thread.

## The shape of a result

Whether the material came from a document or from channel history, the result always has two parts: the answer and the source it came from. The source lets the person who asked open what Claude read and compare it with the reply.

## Answering without documents

A connection is a link from the channel to an outside tool, such as a document store. Claude Tag does not need one to answer questions about the channel's own past. In a channel with no connections at all, this prompt still works:

```text
@Claude what did this channel decide about the retention policy, and when?
```

The reply to a question like this draws on two things: the history of that channel, and Claude Tag's memory, which is the knowledge about the channel that accumulates over time.